# Decision guide for administrators: adopting Claude Approvals

Claude Approvals is a GitHub pull request check that counts approvals against a policy file in the repository. Work through these four questions before a policy file is added.

## 1. Does the organization qualify?

Approvals is in public beta as part of Claude Ship, for Claude organizations on a Team or Enterprise plan. It runs on github.com, including GitHub Enterprise Cloud. Compliance settings narrow that group:

| Setting | Result |
|---|---|
| Zero Data Retention enabled | Not available |
| HIPAA configuration applied | Not available |
| Customer-managed encryption keys (CMEK) | Not available |
| FERPA or Access Transparency settings | Can't start Approvals |

## 2. Who controls the switch?

Once the prerequisites are met, whoever can merge a policy file into the default branch can turn Approvals on. If that is too open, an Owner or Claude Ship admin of the Claude organization can turn it off for the whole organization. Merging a policy file afterward doesn't turn it back on.

## 3. Should the check block merges?

If so, mark **Claude Approvals** as a required check in GitHub and enforce the policy. Both steps are needed. A check left optional allows a pull request to merge without human review.

## 4. Can a policy replace the CI gate?

It can't. A rule may carry a condition that reads facts about the pull request, such as the number of changed lines, who opened it, and the branch it targets. A condition can also read a classifier's answer, which is a model's judgment on a question like how risky the change is. CI results are outside what a condition can read, so CI stays its own required check in GitHub.